Data engineer Noor starts an interactive Claude Code session with `claude --bare` because it launches faster. Her database MCP server isn't available, and the session isn't connected to her editor either, although both work in her normal sessions.

Both gaps come from bare mode. With `--bare`, only MCP servers supplied on the command line connect, for example through `--mcp-config <file-or-json>`; a server in the project's `.mcp.json` stays off. In an interactive session, Claude Code also skips the automatic IDE connection unless she passes `--ide`.

Noor restores both with:

```bash
claude --bare --mcp-config mcp.json --ide
```

Before v2.1.286, an interactive `--bare` session connected the MCP servers that a normal session would, so colleagues on older versions may see different behavior.